"List opt statuses of phone numbers assigned to SMS consent" is the endpoint listed under SMS Consent for Zoom Phone in the Zoom plugin's granular scopes reference, a file in anthropics/knowledge-work-plugins that matches Zoom API endpoints to OAuth scopes. It is a read operation on the resource `sms_consent_number_opt_status`, and the reference gives it two scopes, one ending in `:admin` and one ending in `:master`.

```
phone:read:sms_consent_number_opt_status:admin
phone:read:sms_consent_number_opt_status:master
```